A department's training coordinator wants to know what ground a course covers before recommending it to graduate students in immunology. She needs the outline of AI Fluency for Scientists, the beta course on Claude Academy.

The course is organized into six sections, in this order:

1. Lay the groundwork
2. Give AI the context and goals it needs
3. Build good habits for working with AI
4. Learn to work agentically
5. Find the edge of Claude's evolving capabilities
6. Set benchmarks for the progress that matters to you

The sequence moves from planning what to share, through context and habits, to handing over whole workflows, testing how far AI can go today, and measuring new models against one's own tasks.